Threads in the multiagent setup of Anthropic's Ship Your First Managed Agent workshop are investigators opened by an incident commander agent, one for each on-call page. Every thread has its own context and its own model setting. All of them share one container. When an investigator calls a custom tool, that call arrives on the same event stream as the commander's calls.